**Q: Can developers add their own HTTP headers to Claude Code's requests so our gateway sees them? And could they override the auth header that way?**

Developers can add headers by setting `ANTHROPIC_CUSTOM_HEADERS`. The headers set there appear on Claude Code's API requests alongside the ones Claude Code includes itself, so your LLM gateway receives them. Authentication headers have an exception: with company sign-in, Claude Code drops a custom `Authorization` or `x-api-key` header. In that mode, `Authorization` carries the company sign-in's token instead. If a developer on company sign-in reports that a custom `x-api-key` or `Authorization` value never reaches the gateway, this rule is the explanation.